**Worked Example: An iOS App with a Monthly Subscription in the RevenueCat Plugin**

This example uses the four slash commands of the RevenueCat plugin for Claude Code, a plugin for managing a RevenueCat in-app purchase backend. A developer has an iOS app and wants to sell a monthly subscription. The order shown is one way to work through the commands.

The developer begins with the app. In the command below, `com.myapp.bundle` is a placeholder that stands for the app's own bundle ID:

```
/rc:create-app ios com.myapp.bundle
```

`/rc:create-app` walks the user through setting up an iOS or Android app, and the walkthrough includes store credentials and SDK code snippets.

Next comes the thing being sold:

```
/rc:create-product subscription monthly
```

This invocation creates a monthly subscription. Subscriptions are one of three product kinds that `/rc:create-product` guides a user through; the other two are consumables and one-time purchases.

To get keys and code for the app, the developer runs:

```
/rc:apikey
```

The command retrieves the project's public SDK keys and supplies ready-to-use code in Swift, Kotlin, or JavaScript.

Finally, the developer looks at the project as a whole:

```
/rc:status
```

The result is a quick overview of the project configuration. It reports counts and health indicators for four categories: apps, products, entitlements, and offerings.